**A teammate typed the preserved-thinking option from memory and I'm reviewing the PR. Are there accepted aliases for the key?**

Only one name is documented: `block_binding.prefix_mismatch_behavior`, which sits under `thinking.block_binding` in a Claude API request. It controls what happens when a replayed thinking block fails the prefix check, the test that the conversation before the block is unchanged. The values are `"error"` and `"drop_block"`. Production code should write exactly that key, so ask for a correction if the PR spells it any other way. The relevant fragment of the request body is:

```json
"thinking": {
  "block_binding": {"prefix_mismatch_behavior": "error"}
}
```

The setting goes with the beta header `thinking-binding-controls-2026-08-01`.